A developer maintaining an internal procurement bot on the Claude API wants a log that shows when Anthropic staff accessed the company's data. The feature for this is Access Transparency, which records access to customer data by Anthropic personnel, for everything that Access Transparency covers. It starts recording within 2 hours of turning on, and an event reaches the Activity Feed within 2 business days of the access it records.

One limit matters for this bot. Its workspace uses Enterprise Frontier Safeguards (EFS), a beta offering that writes encrypted safety data to customer-owned storage, a bucket in the company's own cloud account. On Claude Platform, meaning the Claude API set up in the Claude Console, Access Transparency has no record for data in customer-owned storage. The developer shouldn't build a dashboard expecting Access Transparency events for the contents of that bucket.